**Q: Our users keep asking to pick a different webcam or headset mic during a call. With the Zoom Video SDK on the web, how do I find the devices and change between them?**

The custom video guide in the partner-built Zoom plugin for Claude splits this between two objects. Listing devices is done on the imported `ZoomVideo` object, and switching is done on the media stream:

```javascript
const cameras = await ZoomVideo.getCameras();
const mics = await ZoomVideo.getMicrophones();
const speakers = await ZoomVideo.getSpeakers();

async function switchCamera(deviceId) {
  const stream = client.getMediaStream();
  await stream.switchCamera(deviceId);
}

async function switchMicrophone(deviceId) {
  const stream = client.getMediaStream();
  await stream.switchMicrophone(deviceId);
}
```

`getCameras()`, `getMicrophones()` and `getSpeakers()` return the available devices. To change one, pass the chosen device's ID to `stream.switchCamera(deviceId)` or `stream.switchMicrophone(deviceId)`, where `client` is your joined Zoom Video SDK client.